After a test call, podcast producer Aisha asks her developer for the recording. The bot's log said raw recording had started and showed no errors, yet nothing new is on the server's disk.

That result is expected. The Zoom plugin's Meeting SDK Bot (Linux) guide, in the anthropics/knowledge-work-plugins repository, marks it as important that the Zoom Meeting SDK method `StartRawRecording()` does not create a file. Despite its name, it only enables access to the raw audio and video data streams.

The bot still has to subscribe to those streams. Audio arrives as PCM data through an `IZoomSDKAudioRawDataDelegate`, and video arrives as YUV420 frames through an `IZoomSDKVideoRawDataDelegate`. Persisting a recording once that data arrives is the developer's job, according to the guide. For Aisha's audio, that could mean passing the PCM to a WAV or FLAC encoder, one of the typical outputs the guide lists.